**Q: First week with the Anthropic Python SDK! How do I get Claude to recall what the user said two messages ago?**

A: Keep a list and resend it, because the Messages API is stateless unless you use a message thread. Each turn has three steps: append the user message, send the whole list, then append the assistant's reply.

```python
import anthropic

client = anthropic.Anthropic()
messages = []

def send(user_message: str) -> str:
    messages.append({"role": "user", "content": user_message})
    response = client.messages.create(
        model="claude-opus-5-6",
        max_tokens=16000,
        system="You are a helpful assistant.",
        messages=messages,
    )
    assistant_message = next(
        (b.text for b in response.content if b.type == "text"), ""
    )
    messages.append({"role": "assistant", "content": assistant_message})
    return assistant_message

send("My name is Alice.")
print(send("What's my name?"))
```

The second request contains the first exchange, so Claude Opus 5.6 can answer "Alice". The name reaches the model through `messages` alone.